# Beta Headers, Illustrated by Managed Agents Webhooks

Not every capability of the Claude API belongs to the standard API. Experimental features and new model capabilities can be made available earlier, and a beta header is the means by which a developer gains access to them before they become standard.

Webhooks in Claude Managed Agents show the mechanism at work. Managed Agents sessions are long-running interactions, and webhooks notify an application of major state changes in them without polling. An event such as `session.status_idled`, for instance, reports that the agent is awaiting input. The feature is in beta, and so it lists a required beta header:

```
managed-agents-2026-04-01
```

Two details about this requirement are easy to misread.

The first concerns scope. The value carries the name of Managed Agents, not of webhooks, and it is the only header that webhooks list as required. No additional header specific to webhooks appears alongside it.

The second concerns models. Because beta headers can unlock new model capabilities, a reader might guess that the beta label on webhooks is tied to particular models, perhaps the newer ones. It is not. Webhooks carry beta status on every model. An agent running on `claude-opus-4-6` and an agent running on `claude-fable-5-2` are in the same position: both models are supported, and for both the webhook feature is a beta that requires `managed-agents-2026-04-01`. Selecting a different model is therefore not a route to a non-beta version of webhooks.